Reusing an `ant` CLI login in a separate HTTP client raises a pair of needs: obtaining the token to send to the Claude API, and knowing which login is in effect. After `ant auth login`, the active profile's access token comes from `ant auth print-credentials --access-token`. The organization and workspace of the login, along with a warning about any environment variable that overrides it, come from `ant auth status`.

```bash
ant auth status
TOKEN=$(ant auth print-credentials --access-token)
```

CI is handled differently, through Workload Identity Federation.